A newly hired paralegal hears a senior lawyer mention that the team might start using a "tracker in Claude" and wonders what kind of thing that is and what it could do for the department. In Claude, these are called artifacts: interactive tools, trackers and dashboards among them, that a team can use and share. Anthropic's legal gallery for Claude for Legal, announced on October 28, 2026, collects artifacts built around specific tasks. Anthropic names three examples of those tasks: reviewing a stack of contracts, keeping track of regulatory changes, and taking in the legal requests that come from the rest of the business. The paralegal can browse the gallery in Claude or start from the Claude for Legal page.